**Group sharing for Claude artifacts**

Group sharing ties access to a Claude artifact to the group's current membership. A person removed from the group, including through the identity provider, loses the access that group gave them shortly after the change syncs. Their access remains if the artifact reaches them by another route, for example a direct share or a different group.